**Why an early instruction can disappear from a long session**

An agent built on the Claude Agent SDK may lose track of a rule that was stated only in its first prompt. The cause is compaction: to free context space, the SDK swaps older messages for a summary, and the summary does not necessarily retain particular instructions from the start of the conversation. A rule that has to last, such as a naming convention for new files, needs a location that is supplied again with each request. That location is CLAUDE.md, loaded via `settingSources`.